**How do I tell which cloud a federated caller came from?**

*Some rows in our Claude cost breakdown have type `federated_actor`. Where does it say whether that's AWS, Azure or Google, and which account?*

Read the actor's `provider` object, which names the trusted provider that asserted the caller's identity. In the Claude API's beta `GET /v1/organizations/analytics/cost` endpoint, its `type` determines the other fields:

- `aws`: `account_id`, the AWS account that the organization is bound to, and `signed_principal`, the AWS-signed ARN of the IAM principal that made the requests.
- `azure`: `subscription_id`, the bound Azure subscription.
- `gcp`: `project_number`, the bound Google Cloud project.
- `oidc`: `issuer`, the federation issuer's URL, which can be null.

The actor appears only when the request includes `group_by[]=actor`.